A finance operations lead repeats the same manual chore every week and thinks the tooling could handle it. She is unsure whether to pitch a small change or a whole new workflow, and what she would be asked in each case.

In the TRES Finance plugin for Claude Code, the `tres-request-skill-update` skill handles both pitches. For feature requests and improvements, it has Claude ask what problem the change would solve, how she handles it today without the feature, what the ideal experience would look like, and how often the need comes up.

If she proposes an entirely new skill, the questions differ. Claude asks what workflow or task the skill would automate, who on her team would use it and how often, for a walk through a concrete example of use, and what data source it would need: the TRES MCP, an external API or local files.